**Q: Could someone show me an actual curl command for forcing our organization's Plugin onto a specific version?**

Here is a call to the Update Plugin endpoint of the Claude Enterprise Plugins API. Set `$PLUGIN_ID` to the ID of an organization-owned Plugin (prefixed `plugin_`) and `$ANTHROPIC_API_KEY` to an Admin API key with the `write:plugins` scope.

```bash
curl https://api.anthropic.com/v1/organizations/plugins/$PLUGIN_ID \
    -H 'Content-Type: application/json' \
    -H 'anthropic-version: 2026-10-21' \
    -H "Authorization: Bearer $ANTHROPIC_API_KEY" \
    -d '{
          "served_version_id": "pluginver_01KaZmQpRsTuVwXyZ2b4c6d8"
        }'
```

Replace the `pluginver_` value with your own version ID. The request makes that version the one members are served and pins it, and the pin cannot currently be undone.